**`ANTHROPIC_API_KEY` and `CLAUDE_CODE_OAUTH_TOKEN` repository secrets**

`ANTHROPIC_API_KEY` and `CLAUDE_CODE_OAUTH_TOKEN` are the two repository secrets that the Claude Code GitHub Action can authenticate with in manual setup, the path that skips `/install-github-app`. A repository adds one of them. `ANTHROPIC_API_KEY` holds a Claude API key from the Claude Console at platform.claude.com. `CLAUDE_CODE_OAUTH_TOKEN` holds an OAuth token that authenticates with a Claude subscription on a Pro, Max, Ultra, Team, or Enterprise plan.